The search + execute pattern is the `build-mcp-server` skill's design for MCP servers that wrap a large API surface of 50+ endpoints. Instead of registering every endpoint as its own tool, the server exposes just two, `search_actions` and `execute_action`. Both draw on a catalog of actions, where each entry has an `id`, a `description` and a `paramSchema`.

```typescript
const CATALOG = loadActionCatalog(); // { id, description, paramSchema }[]
```